A sign-in address hosted apart from its MCP server stopped receiving the server's configured headers in third-party deployments of Claude Desktop v18.35363.2, released on 2026-12-04. Administrators whose sign-in address depended on them needed to act ahead of the update, either exempting the address at the gateway or serving it at the scheme, host and port of the server's `url`. The cause was a new limit on `managedMcpServers` entries, which confined `headers` and `headersHelper` output to that destination.